Web search hits in the Claude API's beta Messages endpoint are each described by a `title`, a `url` and an `encrypted_content` string, with `page_age` as an optional string or null. Such an item has `type: "web_search_result"`. An array of these items, or an error object in its place, forms the `content` of the block typed `web_search_tool_result`. That block also needs a `tool_use_id` that begins with `srvtoolu_` and fits the pattern `^srvtoolu_[a-zA-Z0-9_]+$`.